**`CLAUDE_CODE_USE_MANTLE`**

`CLAUDE_CODE_USE_MANTLE` is the environment variable that turns on Claude Code's support for Amazon Bedrock powered by Mantle. Claude Code, Anthropic's agentic coding tool for the terminal, added this support in version 2.1.94. The changelog gives the setting with the value `1`:

```bash
CLAUDE_CODE_USE_MANTLE=1
```